An advisor heading into a client review may need one document showing which alternative investments are held on platform, whether they are tracking to the client's goals, and which items call for attention, with the liquid holdings alongside so the alternatives are not viewed alone. That document can be scoped to a client, a household, an IRA, a trust or a named account. Anthropic's Claude for Financial Advisors plugin (GitHub: anthropics/claude-for-financial-advisors) produces it through a skill named alts-brief.